Reading through a colleague's code, Ravi meets a response branch he doesn't recognise. The function updates things attached to an agent session, and one branch handles neither a repository nor a file. He wants to label it correctly in a comment.

The branch handles `BetaManagedAgentsMemoryStoreResource`. In the Claude API's Managed Agents beta, this object represents a memory store attached to an agent session. It is one of three types that the Update Session Resource endpoint (`POST /v1/sessions/{session_id}/resources/{resource_id}`) lists as its return value, next to `BetaManagedAgentsGitHubRepositoryResource` and `BetaManagedAgentsFileResource`.

Ravi's comment can say "memory store attached to the session", with a caution added: the endpoint's body takes a new `authorization_token`, and token rotation is currently supported only for `github_repository` resources, not for memory stores.